**The `connection-change` event**

`connection-change` reports connection state changes on a web Zoom Video SDK client. In the Zoom plugin's Session Join Pattern, the listener reads two payload fields, `state` and `reason`. A state of `'Closed'` makes it log the reason for the disconnection and call the example's own `cleanup()` function, while `'Reconnecting'` makes it log the reconnection attempt along with the reason.

```javascript
client.on('connection-change', (payload) => {
  if (payload.state === 'Closed') {
    console.log('Disconnected. Reason:', payload.reason);
    cleanup();
  }
  if (payload.state === 'Reconnecting') {
    console.log('Reconnecting...', payload.reason);
  }
});
```